`"text"` is the event name to pass to `stream.on()` in the Anthropic TypeScript SDK when only the newly generated text of a Claude reply matters. The listener receives the delta, meaning the latest increment of text, as a plain string. No manual filtering of `content_block_delta` events is needed.

```typescript
const stream = client.messages.stream({
  model: "claude-opus-5-6",
  max_tokens: 64000,
  messages: [{ role: "user", content: "Describe a lighthouse" }],
});

stream.on("text", (delta) => process.stdout.write(delta));

const finalMessage = await stream.finalMessage();
```